An operator of a Claude Code self-hosted environment may configure a git URL rewrite on a runner and see that one repository ignores it. That is expected when Anthropic-managed git, also called the Anthropic git proxy, serves the repository: its git traffic goes through Anthropic, and rewrites don't apply. The two runner flags affected are `--git-host-rewrite` and `--git-ssh-rewrite`. Self-hosted environments are available in public beta on Team and Enterprise plans.